`workflow_run.status_ended` and the agent's turn on a run's ending notice are separate things in Claude Managed Agents (beta), and an interrupt affects them differently. A dynamic workflow run that ends after a `user.interrupt` still sends the event. The agent's turn on the notice, however, might not come at all. A client that needs the outcome has two options: read `result` itself, or send a `user.message` to the agent.